# Reference card: what each limit measures

Async tools in Claude Managed Agents (beta, header `managed-agents-2026-04-01`) let the agent start scripts that make tool calls. Limits keep their values, apart from the time limit for a call that becomes an MCP Task. What matters in practice is the unit over which each limit counts.

**Per call: time**

- `bash` gets about 5 minutes.
- An MCP tool gets about 4 minutes, extended to about 5 if its server keeps streaming the response.
- Other tools that `EnvironmentWorker` or the session tool runner runs get 325 seconds in the latest version of the SDK.
- A custom tool call has no time limit of its own when your code answers it without either helper.

**Per script: output and results**

The limits on what a script outputs and on its calls' results add up from the script's start to its end.

**Per thread: memory**

One limit covers all of a thread's open scripts together. Every script counts toward it, along with its data and its open calls. The ceiling moves: it can be lower while other threads or sessions use a lot of memory, so a workload that fit once might not fit again.

**Per turn: turn limits**

A turn lasts until no script is open, unless a stop ends it first. A message that the agent reads before then continues the same turn, and the turn's limits keep counting without a reset. This applies to messages from you and to messages from inside the session, of which there are three kinds: a subagent's reply, a follow-up from the primary thread, and the notice that a workflow run ended. Any arriving message also ends the agent's wait, the pause that follows a response that only starts scripts or uses no tool.